`expiresAt()` on `FileMetadata` returns an `Optional` in the Anthropic Java SDK. For a file in the Claude Files API that has no expiry, the `Optional` is empty. Read it through `client.files()` with no beta header (SDK 2.56.0 or later), because requests that send the older `files-api-2025-04-14` header get the value back only when an expiry is set. The expiry comes from `expiresInSeconds` at upload and isn't a guaranteed-deletion control.

```java
FileMetadata meta = client.files().upload(
    FileUploadParams.builder()
        .file(Paths.get("/path/to/doc.pdf"))
        .build());
System.out.println(meta.expiresAt()); // an Optional
```